Analysts, investors and asset managers are the three groups that one Claude marketplace plugin says it was designed for, specifically those "who need reliable real estate data quickly to make informed decisions." That statement of audience comes from the claude.com listing for Yardi Matrix, a real estate market intelligence plugin that users can add to Claude.